**A request sent on March 1: when does its retention period end?**

*Concrete example, please. My app sends a request on March 1 in a workspace with Enterprise Frontier Safeguards. What do I count from, and for how long?*

Count from March 1, because the clock starts when you send the request. Enterprise Frontier Safeguards (in beta) gives Sealed Safety Data a retention period of up to 28 days, so for that request the period ends no later than March 29. Sealed Safety Data is the prompts, responses, and model reasoning, encrypted in Anthropic's format.

Removal from your bucket follows its own rules. In Google Cloud Storage, lifecycle rules delete an object after it's 28 days old and permanently remove it at least a day later. In Amazon S3 on Claude Platform, old versions and some objects stay longer.